Content endpoints in Anthropic's Compliance API offer both read and delete operations on claude.ai material. Readable items are chat content, files, and project attachments. Items that can be deleted on demand are chats, files, and projects. All of these operations require a Compliance Access Key carrying the relevant scope; an Admin API key is not the supported key type for them. The content endpoints serve Claude Enterprise data only.